**Is a newly added directory visible to sandboxed tools when the hook starts?**

Yes. When a working directory is added during a Claude Code session, the sandbox and permission state are updated before any hook for the add begins, so tools running in the sandbox can see the folder at that point. Keep in mind that the hook's own commands get no sandbox, so a dependency install launched from the hook executes unsandboxed. This ordering belongs to the `DirectoryAdded` event, triggered by `/add-dir` or `register_repo_root`.